**Identifying an account that has no blockchain address**

Because an exchange account has no blockchain address, the tres-wallets-upload skill of the TRES Finance plugin for Claude Code reuses the account name as the `identifier`, matching `name`. The exchange itself is given by uppercasing its `id` into `parentPlatform`, which turns `binance_exchange` into `BINANCE_EXCHANGE`. Alongside these go `tags` and `enforceCollectTransactions: true`. Together with the `platformKeys` credentials, they form one account's input to the TRES `updateBatchInternalAccounts` mutation:

```json
{
  "name": "<accountName>",
  "identifier": "<accountName>",
  "parentPlatform": "<EXCHANGE_ID_UPPERCASE>",
  "tags": ["<tag1>"],
  "enforceCollectTransactions": true,
  "platformKeys": "{\"api_key\": \"...\", \"api_secret\": \"...\"}"
}
```